Get Chat Project Usage and `GET /v1/organizations/analytics/projects` are two Claude Enterprise Analytics API operations that supply claude.ai project IDs for the beta project tag endpoints. The first covers classic projects, and the second covers the new projects experience. Both require the Analytics API to be turned on and the `read:analytics` scope. They list projects with activity in the requested period, which for classic projects means chat activity, and return each ID in `project_id`.